"Can I fix the typo in our returns skill with the same call that assigns add-ons to the support channel?" asks a developer at a cosmetics brand whose staff work with Claude in Slack.

No, because two different APIs are involved. Uploading a plugin or editing its contents is the job of the Plugins API, so the typo fix goes there.

The Bundle plugins endpoints of the Claude Tag API (beta, Claude Enterprise organizations only) control which plugins a Claude Tag Bundle loads. A Bundle supplies Claude with tools in the Slack channels and workspaces it's attached to. These endpoints fit three jobs:

- keeping a version-controlled list of the plugins that Claude should load in Slack
- giving a team a plugin from a pipeline
- making a plugin stop loading in Slack

Assigning the returns plugin to the support team from a pipeline is the second job.